A furniture shop's assistant calls the Claude API both to answer product questions and to place orders. Now and then a call stalls, and the developer wonders about firing the same request again when the first is late.

That pattern is a hedged request: a second attempt started at a deadline, with the application keeping whichever attempt finishes first. It is one way to bound the slowest tasks.

Hedging should be used only for operations that are safe to run twice. Answering a question about sofa dimensions qualifies, since two runs leave nothing changed. A task that places an order through a tool does not, because both attempts might place it. The developer should hedge the question path, leave the ordering path unhedged, and account for the second attempt that each late task pays for.